`Anthropic` is the name of both the package and the root namespace of the official Anthropic SDK for C#. Running `dotnet add package Anthropic` adds the package to a .NET project. Writing `using Anthropic;` in a source file then makes `AnthropicClient` available, which is the client class that C# code uses to call the Claude API.

```bash
dotnet add package Anthropic
```

```csharp
using Anthropic;

AnthropicClient client = new();
```